An engineering manager, Tomás, hears that a designer on another team is using a Plugin that one of his developers owns. He wonders whether the developer opened it to the whole company, to a group, or only to that designer.

All three are possible. In the Claude API's organization Plugins endpoints, the owner of a member-owned Plugin can have given a share to any of these audiences:

- every member of the organization
- an RBAC Group
- one member

To see which shares exist, Tomás can call List Plugin Shares with the Plugin's ID:

```
GET /v1/organizations/plugins/{plugin_id}/shares
```

The endpoint returns the shares that the owner has given, whichever of the three audiences each one went to, with the most recently granted share listed first.